An upgrade ticket for a circuit-board design copilot reads "bump Claude Opus 5.5 to Claude Opus 5.6". The copilot runs on Microsoft Foundry (hosted on Azure), and its day-long layout sessions depend on the API boiling down earlier discussion by itself.

That mechanism is threshold compaction, a Messages API beta enabled with a `compact_20260112` edit and the beta header `compact-2026-01-12`. On Microsoft Foundry (hosted on Azure), three Opus models support it: Claude Opus 5.5, Claude Opus 5 and Claude Opus 4.8. Claude Opus 5.6, Claude Opus 4.7 and Claude Opus 4.6 are missing from that platform's supported list.

Microsoft Foundry (hosted on Anthropic) supports all six Opus versions. To keep threshold compaction, the team can stay on Claude Opus 5.5 where it is, or run Claude Opus 5.6 on the Anthropic-hosted variant.